**`content`, `content_sha256`, `content_size_bytes`, `path`: what redaction empties**

These four fields of a memory version in Claude Managed Agents (beta) are the ones that redaction clears. A memory version is a snapshot of one change in a memory store.

- `content`: the memory's text
- `content_sha256`: the hash of that text
- `content_size_bytes`: its size in bytes
- `path`: where the memory sat in the store

RedactMemoryVersion (`POST /v1/memory_stores/{memory_store_id}/memory_versions/{version_id}/redact`) wipes all four in the targeted version. The actor and timestamps are outside this set and are preserved. The endpoint uses the `agent-memory-2026-07-22` beta header.